**Is my voice being used to train Claude?**

*Q: So a friend told me that any time you speak to an AI app, your voice ends up as training material. I dictate to Claude on my phone constantly, on the free plan. Is that happening to me?*

A: Your friend's claim doesn't hold here. For consumer products such as Claude Free, Pro and Max, Anthropic does not use your voice from dictation on the Claude mobile apps to train its models.

Keep the voice and the transcript apart, though. Dictation converts what you say into text, and that transcribed text may be used if you have allowed Anthropic to use your chats or coding sessions to improve Claude. In that case, its use follows your privacy settings.